WIF with Okta is the pairing of Workload Identity Federation (WIF) on Claude Platform with Okta as the identity provider. It federates Okta service application identities to the Claude API. WIF in general authenticates workloads using short-lived identity tokens that your own identity provider issues, and in this pairing the identity being federated is the one that belongs to an Okta service application.